**Q: Our COBOL migration won't fit in one sitting. I'm assuming that if I end my session with the AWS Transform plugin halfway through, I have to start over from the assessment?**

No, you don't have to start over. The AWS Transform plugin for Claude persists state between sessions, which means its record of the work carries over from one session to the next. Its marketplace listing says this is done "so you can resume where you left off". Transformations in the plugin follow an assess → plan → transform → validate workflow, and a mainframe COBOL to Java migration that you stop partway can be picked up again in a later session.